The PlanetScale plugin is listed in the Claude marketplace and supplies an authenticated, hosted MCP server. That server connects Claude directly to a user's PlanetScale resources, namely their organizations, databases, branches, schema and Insights data. Insights here means PlanetScale Insights, the part of PlanetScale through which the plugin surfaces slow queries.